Home inspectors upload their field notes to an app that produces two things with `claude-sonnet-5-6`: one-line photo captions and forty-page property reports. Captions always finish. Reports sometimes cut off in the middle of the plumbing chapter, and the developer wants a fix that leaves the caption code alone.

Resumable Messages fits because each request enables it individually. It is a Claude API beta with the beta header `resumption-2026-10-08`, so the developer can enable it for reports and skip it for captions. A request that enables it can pause, streamed or not. At `max_tokens` or the server timeout, `content` holds the complete blocks, and `stop_details.resumption` carries a token when the turn can be resumed:

```json
{"type": "available", "token": "..."}
```

The app checks for `available` specifically, since other types exist and new ones can be added. On Amazon Bedrock, the beta isn't offered in AWS GovCloud.